**The artifact viewer blocks page-started downloads**

The artifact viewer on claude.ai, which displays the web pages that Claude Code publishes as artifacts, blocks any download a page starts itself. Links to `data:` or `blob:` URLs are included in the block. If a page already has download buttons built that way, ask Claude to rebuild them with the downloads capability, the mechanism claude.ai gives artifacts for offering viewers a generated file. Artifacts are available on Pro, Max, Ultra, Team, and Enterprise plans.